**Q: In plain English, what is Claude's Messages API complaining about with `` `tool_result` blocks must come before other content ``? My crawler tool reports back some time after it starts.**

Your crawler is an async tool: you answered its call with `status: "running"` first and sent another `tool_result` for that call later. That later block is a late result. The error says something that isn't a tool result, such as text or an image, was positioned in front of it. The content can sit in the same `user` message as the late result. It can also sit in a `user` message immediately before, since the Messages API merges consecutive `user` messages. Put the results ahead of that content and resend the request.